The Spotify Ads API plugin, which manages Spotify ad campaigns through natural language, is marked "Verified" in the developer tier field of its Claude marketplace listing. The marketplace explains the label this way: "Verified plugins come from developers whose identity Anthropic has verified." The tier is therefore a statement about who made the Spotify Ads API plugin, namely a developer whose identity Anthropic has confirmed.